In Anthropic's claude-for-legal repository, the regulatory-legal plugin's cold-start-interview skill handles solo and small-firm users with no hierarchy differently from other settings. It skips the escalation-chain questions and reframes the topic. Where it would otherwise ask "who approves a material gap response," it asks "when do you pull in outside counsel or a colleague for a second opinion." The escalation field in the resulting practice profile maps to *consult*, not *route for approval*.